Kwame's parser crashes on the first line: he assumed that asking the Claude API for skills would hand back a bare JSON array, and his code tries to iterate over the whole body.

The beta List Skills endpoint, `GET /v1/skills`, wraps its results in an object with two fields. The skills live in `data`, which is an array of `BetaSkill` objects. Beside it is `next_page`, holding either a string token for fetching the following page or `null` when nothing remains. The outline of a final page, with the skill entries left out, looks like this:

```json
{
  "data": [],
  "next_page": null
}
```

Kwame changes his code to loop over `data`, and he types `next_page` as nullable so that it accepts both a string and `null`. When it holds a string, he passes it as the `page` query parameter on the next request.